**Questions and answers about the Unwrap plugin's capabilities and tools**

**What does Unwrap say it can do with customer feedback?**
According to its listing in the Claude marketplace, the Unwrap plugin lets users bring in themes and anecdotes from customer feedback, apply metadata filters, and study how issues trend over time.

**How many tools does the plugin have?**
The marketplace page for Unwrap lists 24. Among them are `get_started`, `list_views`, `list_feedback_integrations`, `plot_chart` and `leave_feedback`.

**Which tool names mention filters or segments?**
Three do. `discover_filter_schema` is the only one of the 24 with "filter" in its name, while `search_segments` and `list_segment_field_values` both refer to segments.

**Are any tools named for documentation?**
Yes, two of them are: `search_documentation` and `read_documentation_article`. They sit next to each other in Unwrap's tool list.

**Which tools begin with "query"?**
Unwrap lists `query_support_iq` and `query_manual_qa` near the end of its tools. A third name with the same prefix, `query_feedback_data`, appears earlier.

**What comes last in the list?**
The final two entries are `review_focus_area` and `find_focus_areas`. The first uses the singular "area" and the second the plural "areas", a difference worth noting when writing either name.

**Does the listing explain each tool individually?**
It does not. The page gives the tool names and a brief description of the plugin as a whole.